**Q: I'm writing the getting-started guide for our Go repo. Should the sample show `WithAPIKey("your-api-key")` and tell people to swap in theirs?**

Show the environment-based client instead, since swapping in a real key means hardcoding it, which Claude API Go code should not do. For local development, the preferred form in the Claude API Go SDK takes no arguments:

```go
client := anthropic.NewClient()
```

Have readers set `ANTHROPIC_API_KEY` or `ANTHROPIC_AUTH_TOKEN`, or sign in with `ant auth login`, and the client resolves its credentials from there.

The explicit form has one purpose, which is injecting a specific key when you must:

```go
client := anthropic.NewClient(option.WithAPIKey("your-api-key"))
```

If the guide mentions it, label it as that exception and note that `option` is imported from `"github.com/anthropics/anthropic-sdk-go/v2/option"`.